Tomas is chasing a bug that begins in a mobile app and ends in a backend service. The two live in separate GitHub repositories, so he has been running two conversations with Claude and copying findings between them by hand.

Claude's GitHub integration removes the need for that shuttling, because multiple repositories can be added to a single chat or a single project, giving Claude comprehensive context for the task. In a chat, he clicks the "+" button in the lower left corner, selects "Add from GitHub" and chooses files and folders in the file browser. In a project, the "+" button in the upper right corner of the project knowledge section offers "GitHub".

One limit applies: the repositories must fit within Claude's context window. Tomas should pick the files central to the bug and skip unnecessary ones to stay within token limits.